# Troubleshooting: the `ant` CLI still sees the old workspace

**Symptom.** You changed a profile's workspace in the `ant` CLI for Claude Platform with the command below, but commands run under that profile still see only resources from the previous workspace.

```bash
ant profile set workspace_id wrkspc_01... --profile other-ws
```

**Cause.** A profile is the name under which the CLI stores a sign-in and its settings. Writing `workspace_id` updates the target workspace in the profile config and leaves already issued credentials bound as they were. The token from your earlier `ant auth login` is still scoped to the workspace it was issued for.

**Check.** List your profiles, then see which credential and workspace the CLI selected:

```bash
ant profile list
ant auth status
```

`ant auth status` prints the active profile and the workspace that the active token is scoped to. Also look for `ANTHROPIC_API_KEY` or `ANTHROPIC_AUTH_TOKEN` in your environment. Either variable takes precedence over the active profile and over a profile named by `ANTHROPIC_PROFILE`. With the latest version of `ant`, passing `--profile` makes requests ignore both variables, unless you pipe a key or token to the command.

**Fix.** Moving a profile takes two actions, and only the first has been done. Complete the move by signing in again under that profile, which mints a token for the workspace now recorded in its config:

```bash
ant auth login --profile other-ws
```